**Briefing: the Juicebox plugin for Claude**

Juicebox is a plugin listed in the Claude marketplace on claude.com, at https://claude.com/marketplace/plugins/juicebox. Its one-line summary reads: "Launch sourcing agents and get candidate and usage insights from Juicebox in Claude." Sourcing here refers to the work of finding candidates, and the listing page carries an "Add to Claude" link that opens in a new tab.

**What the connection offers.** According to the listing, a person who connects Juicebox to Claude can do two kinds of things. The first is to explore their sourcing insights by asking about usage, projects and outreach. The second is to put Juicebox's Agents to work finding candidates, and the listing says that a Juicebox agent can be launched straight from a job description.

**What the plugin exposes.** Twelve tools appear on the listing, in alphabetical order:

1. `create_agent`
2. `get_agent_schema`
3. `get_candidate_details`
4. `get_data`
5. `get_project`
6. `get_schema`
7. `manage_agent`
8. `ping`
9. `resolve`
10. `search_shortlist`
11. `start_sourcing`
12. `whoami`

Five of these names begin with `get_`, and three contain the word "agent": `create_agent`, `get_agent_schema` and `manage_agent`. The listing gives the tools by name only, so its prose summary is what describes the plugin's purpose: sourcing agents on one side, and candidate and usage insights on the other.